**What a failed setup script means for a Claude Code cloud session**

*My cloud session says the setup script failed, yet the chat is open and Claude is responding. I assumed a failed script always kills the session. Do I need to abandon this one?*

No, you can keep working in it. The setup script, if you configured one, runs after your repository is cloned to the cloud VM. A failure means the script exited with a non-zero status, and that leads to one of two outcomes: the Claude Code cloud session fails to start, or it starts without whatever the script failed to install.

Yours is the second case. The session is usable, but anything the script failed to install is missing from it. Once you've fixed the cause, start a new session so the script runs again.